**Q: Where in the self-hosted Claude Managed Agents config do I say which OAuth server issues tokens for an MCP server? We use Keycloak.**

List it in the settings file under `agent_identity.wag.authorization_servers`, where `wag` stands for workload authorization grants (beta):

```yaml
agent_identity:
  # Keep your own issuer and signing key settings here
  wag:
    authorization_servers:
      - issuer: https://login.example.com
        # client_id: cma-deployment-1  # If it requires a client
        urls:
          - https://mcp.example.com/tickets
```

Each entry has an `issuer` and a `urls` list. Add `client_id` if the authorization server requires a client. Because you're on Keycloak, `urls` should hold the full URL of only one MCP server.